A logistics company's dispatch assistant runs on Claude Sonnet 5.5 with thinking turned off, and its settings live in one shared config. A developer copies that config to a second service that uses Claude Opus 5.5. Later she raises the Sonnet service to its deepest effort level for tricky routes. Both changes produce 400 errors from the Claude API.

The shared setting is this one:

```json
{"thinking": {"type": "between_tools"}}
```

Only Claude Sonnet 5.5 accepts `between_tools`, and only when effort (`output_config.effort`, the depth control) is `high` or below. Every other model returns a 400 for it, and so does Claude Sonnet 5.5 at effort `xhigh` or `max`. In both failing cases, the Opus 5.5 service and the high-effort Sonnet 5.5 calls, she should omit `thinking` from the request.